Halfway through connecting GitLab for his team, Jonas generated a token for Claude's account, closed the browser tab to join a meeting, and came back to find that GitLab would not display the value again.

GitLab shows a personal access token only at creation. For Claude Tag's GitLab connector, which authenticates GitLab API requests with the token of a dedicated account, two habits belong to that step. The admin sets an expiry that matches the organization's rotation policy, and stores the token somewhere it can be retrieved once.

Jonas creates another token for the account, gives it the expiry his team uses for its credentials, and saves the `glpat-` value right away. He then goes to **Organization settings > Claude Tag**, adds **GitLab** from the **Claude's connectors** tab, and pastes it into **Claude's personal access token**.